Running one agent on a local Docker setup, on Modal and on Kubernetes without changing the agent, its container image or its HTTP interface is what Anthropic's claude-cookbooks repository demonstrates with its three hosting tiers. The agent in question is the research agent from `00_The_one_liner_research_agent.ipynb`. Modal occupies the second of the three tiers, and the deployment code lives in the directory `claude_agent_sdk/hosting/`.